Refused content needs tidying before another Claude model can continue it. Tool calls with no result are removed first, and any whitespace at the end of a final `text` block is stripped afterward. With the Python SDK, where `response` is a refusal whose `stop_details.fallback_has_prefill_claim` is `true` and `messages` is the original conversation:

```python
blocks = [block for block in response.content if block.type != "tool_use"]
if blocks and blocks[-1].type == "text":
    blocks[-1] = blocks[-1].model_copy(update={"text": blocks[-1].text.rstrip()})
messages = [*messages, {"role": "assistant", "content": blocks}]
```

The appended turn is the assistant continuation message for a retry under fallback credit, the Messages API beta `fallback-credit-2026-07-01`.